**Q: Claude Academy, higher ed collection. Which courses first?**

Begin with the three courses that the Claude for higher education collection places under "Start here":

- AI Fluency for educators, for faculty, instructional designers, and education leaders.
- AI Fluency for students, for students who want AI skills for learning, career planning, and academic success.
- Claude 101, which teaches how to use Claude for everyday work.

Your role is a good guide to choosing between the two AI Fluency courses. Someone who teaches or designs courses fits the educators' course, and a student fits the students' course. Claude 101 is about using Claude itself, from a first conversation through projects, artifacts, skills, and connected tools.